Catalog metrics, skills, and compute profiles each have tools in one blockchain data connector for Claude. Metrics are served by `get_catalog_metric` and `list_catalog_metrics`, skills by `get_skill` and `list_skills`, and compute profiles by `list_compute_profiles`. These five names are found in the tool list that the Claude marketplace shows for the Allium connector.